**`common_area_number` scopes in Zoom Phone**

`common_area_number` is the resource name in two Zoom Phone granular OAuth scopes listed by the granular scopes reference of the partner-built Zoom plugin in anthropics/knowledge-work-plugins. The `write` form goes with the endpoint "Assign phone numbers to a common area", and the `delete` form goes with "Unassign phone numbers from common area". Both come with an `:admin` and a `:master` variant.

```
phone:write:common_area_number:admin
phone:write:common_area_number:master
phone:delete:common_area_number:admin
phone:delete:common_area_number:master
```